A wall display in a film studio's IT room is meant to show one thing: the network ranges from which employees can reach Claude Enterprise. The developer has been offered a key with "audit" in its scope name and wonders whether that is the right fit.

It would work, but it reaches further than the display needs. On an Enterprise Admin API key, the `read:org_audit` scope reads the IP allowlist plus other organization data. The `read:ip_allowlist` scope allows reading the list, which is all that the display's call to `GET /v1/organizations/ip_allowlist` in the IP allowlist Admin API (beta) requires. Neither scope lets the holder change anything on the list. Of the three scopes, only `write:ip_allowlist` brings the ability to replace it, and it includes reading. The studio's primary owner creates the key in claude.ai, in the organization whose list the display shows.